Pure OAuth 2.1 gives a client no standard way to explicitly request a refresh token, as the Model Context Protocol (MCP) proposal SEP-2207 (created 2026-02-04) explains. The Authorization Server decides whether to issue one, weighing its own policies and the client's capabilities, such as the `refresh_token` grant type in client metadata. OpenID Connect (OIDC), along with Authorization Servers that adopt its convention, keeps that OAuth logic and adds the `offline_access` scope so that clients can ask directly. SEP-2207 is Final and historical, and the current MCP specification is authoritative.